**What Find Your Great Is and What Its Claude Connector Does**

Find Your Great is a product that turns the work a person already does into a record of what that person has actually accomplished. Its entry on the Claude marketplace carries the tagline "Understand your work impact — ask about what you actually did, decided, and changed." The product connects to Slack, GitHub, Linear and the person's meetings. From that material it works out three things: what the person worked on, what they decided, and what changed as a result.

The connector is the link between this record and Claude. It gives Claude read-only access to the user's record, which lets the user ask about their own work in plain language instead of reconstructing it from memory.

Read-only describes the entire tool set. According to the Find Your Great listing, the connector has 44 tools, every one of them is read-only, and the connector never writes to the user's account on behalf of an AI client.

Two things must be in place before the connector is of use. The user needs a Find Your Great account, and at least one work integration has to be connected to it. The second condition follows from how the tools operate: they read the activity that those integrations capture.